The header `anthropic-beta: ce-plugins-2026-09-01` is accepted by Remove Plugin Installation Setting in the Plugins API for Claude Enterprise organizations, but it is not required. A request that leaves it out must send the `anthropic-version` header. The following call to the endpoint omits the beta header and supplies a version:

```bash
curl https://api.anthropic.com/v1/organizations/plugins/$PLUGIN_ID/installation_settings/$TARGET \
    -X DELETE \
    -H 'anthropic-version: 2026-10-21' \
    -H "Authorization: Bearer $ANTHROPIC_API_KEY"
```